**Shape of the JSON for a batched Claude moderation reply?**

Anthropic's batch moderation example for the Claude API requests an object with a single top-level key, `"violations"`. Its value is an array with one entry per message that contains a violation. The prompt describes the format like this:

```
{
  "violations": [
    {
      "id": <message id>,
      "categories": [list of violated categories],
      "explanation": <Explanation of why there's a violation>
    }
  ]
}
```

Each entry has three fields. `"id"` identifies the message by its position in the batch, `"categories"` lists the unsafe categories it violates, and `"explanation"` gives the reason. In a Python f-string, the braces are written doubled, as `{{` and `}}`.